**Q: What do I have to do in my Python code to kick off a dynamic workflow with the Claude Agent SDK?**

It takes two things. First, allow the `Workflow` tool in `allowed_tools`. Second, ask for a workflow in your prompt in plain words, such as "use a workflow to…".

```python
allowed_tools = ["Workflow"]  # add the tools that the workflow's agents need
prompt = "Use a workflow to fact-check the draft update against its source documents."
```

A dynamic workflow is a JavaScript orchestration script that Claude writes and the Claude Code runtime executes in the background. The subagents that it spawns inherit your allowlist, so include the tools they need. Install `claude-agent-sdk` 0.2.90 or later, which bundles a CLI meeting the Claude Code v2.1.154 requirement.